**Q: How do I turn on source references for a doc I pass to Claude?**

The feature is called citations, and it takes two additions to the document block in your message: a `title` field and a `citations` field. In Python, the two lines look like this:

```python
"title": "earth.pdf",
"citations": { "enabled": True }
```

Place them in the block alongside `"type": "document"` and `"source"`. Setting `citations` to `{ "enabled": True }` is what tells Claude to track where it finds information in the document. The `title` gives the document the name that will show up in the citations Claude sends back. The same two fields are used for PDF documents and for plain text documents.